**We've been treating the `md5` and `size_bytes` in the project attachments list as the final word. Some are null, and a few files show `application/octet-stream`. Are those files broken?**

Those values only mean that nothing was recorded. On a `ProjectFile` returned by the Claude Compliance API's `GET /v1/compliance/apps/projects/{project_id}/attachments`, three fields describe the file's preferred downloadable variant: `md5` (a lowercase hex MD5), `mime_type` and `size_bytes` (the size in bytes). When a value isn't recorded, `md5` and `size_bytes` are null, and `mime_type` falls back to `application/octet-stream`.

The list isn't the final word on any of the three. Use the per-file `/metadata` endpoint whenever you need the authoritative hash, MIME type or size.